A junior engineer new to the rotation wonders what happens to a small anomaly that isn't worth waking anyone for, and what happens when a reading is hard to call. The fictional example policy in anthropics/oncall-kit, `examples/run1-webshop/ONCALL.md`, covers both cases right under its paging table.

Findings below the page tier, meaning ones that don't meet the paging thresholds, are appended to `lessons.md` for the morning log. For unclear cases the policy defers to CLAUDE.md rule 3, which tilts differently depending on the tier: ambiguity resolves toward paging on the page tier, and toward the log on the log tier. An uncertain finding on the page tier therefore leans toward a page, while an uncertain one on the log tier leans toward an entry in `lessons.md`.